A site reliability engineer at a software vendor sends a configuration request to the Claude platform involving an externally held key and one of the company's working areas. The call fails with a 400 status, and she needs to know what is inconsistent.

The error code is `key_profile_mismatch`. The Claude platform Workspaces API returns it when, after the request, the External Key and the Workspace would not have the same user profile. The check concerns the state that the request would produce.

Only two arrangements are valid: the key and its Workspace have the same user profile, or both have none. A profile on just one side breaks the rule, and so do two different profiles. The engineer should compare the user profile of the External Key with that of the Workspace, then adjust her request so that the result fits one of those arrangements.